Turning on async tools is the recommended starting point for a Claude Managed Agents agent config. While its tool calls run, the agent continues its work and answers messages. An approval holds only the call it belongs to. The trade-off is that async tools can add cost. They can be turned off, and there are cases where leaving them off is the right choice.